`/mnt/session/outputs/` is the sandbox directory whose files become retrievable from a Claude Managed Agents session (beta). What the agent writes there shows up in the Files API list scoped to that session shortly after writing finishes, occasionally a few seconds after the session goes idle. When an expected file is absent, wait briefly and list again. Presence in the list means that the file's upload is complete.